Local rules change, so a brief's length, formatting, citation and filing requirements need to be looked up and confirmed as current. The places to look are the forum's local rules and the judge's standing orders, not remembered preferences or a sense of "what this judge usually wants." The drafting notes should point to primary sources by local rule number and standing order section. Claude gets these directions from Anthropic's brief-section-drafter skill, published in the claude-for-legal repository.